The README of the Claude Tag gateway sample (GitHub repository anthropics/claude-tag-wif-gateway-sample) states that Anthropic does not review a customer's gateway configuration. It names two safeguards instead. One is the connection check, a pair of probe requests that the Claude Tag console sends when an admin connects a gateway. The other is the customer's own verification, such as calling the gateway from a channel thread and reading the gateway's authorization log.